**`retry<T>(fn, opts, isRetriable)`**

`retry` is a generic async wrapper in the Zoom plugin's distributed meeting fallback reference. Its `RetryOptions` hold `retries`, `baseMs` and `maxMs`. It calls `fn` up to `retries + 1` times, waits between attempts using the `backoff` helper (exponential delay with jitter), stops early when `isRetriable(e)` is false, and throws the last error on giving up.

```ts
export async function retry<T>(fn: () => Promise<T>, opts: RetryOptions, isRetriable: (e: any) => boolean): Promise<T> {
  let lastErr: any;
  for (let i = 0; i <= opts.retries; i += 1) {
    try {
      return await fn();
    } catch (e) {
      lastErr = e;
      if (i === opts.retries || !isRetriable(e)) break;
      await sleep(backoff(i, opts.baseMs, opts.maxMs));
    }
  }
  throw lastErr;
}
```